The platform lead at a print-on-demand shop would like her agents' packaged know-how to live in a storage bucket, and she is tempted to switch that on during the same evening as the server upgrade.

In self-hosted Claude Managed Agents, `skills.store` is the setting that keeps skills in a bucket. Its timing matters when you move to 0.20.0. Once the servers have run with `skills.store`, releases 0.18.0 and earlier don't start on that database, so the old images that she kept for a rollback won't come up against it.

She should upgrade to 0.20.0 without the setting, run the shop's order agents until she is sure that the release is staying, and add `skills.store` afterward. Keeping the old archive, images and settings supports a rollback during that waiting period.